**Q: Since a Claude Code subagent runs in its own context window, I've been assuming it bypasses the tool hooks we set in settings and managed policy. Do I have to copy them into every agent file?**

No, copying isn't needed. Hooks on tool events from settings files, managed policy settings and plugins all apply inside subagents. Tool events include `PreToolUse`, which fires before a tool is used, and `PostToolUse`, which fires afterward.

Hooks in `settings.json` are session-wide. They fire for a subagent's tool calls the same way they do in the main conversation, so a `PreToolUse` hook that checks Bash commands there also checks the Bash commands that a subagent runs. Put hooks in a subagent's frontmatter when you want ones that run only while that particular subagent is active.